# Questions admins ask about Google data in Claude Desktop

**Can Claude query our BigQuery data if we run Claude Desktop on third-party inference?**
Yes. Claude reaches BigQuery and other Google data through remote MCP servers that Google hosts, such as `https://bigquery.googleapis.com/mcp`. You bring an OAuth client from your own Google Cloud project and set the connection up in the Enterprise Admin Console.

**Where in the console does the server get added?**
Sign in at claude.ai and open **Organization settings**. Under **Desktop 3P**, go to the **Connectors** page. The **Managed MCP servers** area has an **Add → Blank** option, which opens an empty entry to fill in. Finish with **Save changes**.

**Which redirect URI should we register on the Google OAuth client?**
None. The client for Claude Desktop uses the **Desktop app** application type, and clients of that type accept loopback redirects automatically.

**Does every Google server need its own OAuth client?**
No. The **Client ID**, **Client secret**, and **Authorization server** values used for BigQuery also apply to Google's other remote MCP servers.

**Then what changes from one server to the next?**
For the Google Workspace servers (Gmail, Drive, Calendar, Docs, Sheets, Slides, and Chat), the URL and the prerequisites change. Prerequisites include the MCP services and APIs to enable in your Google Cloud project, and Google's Workspace guide lists them per server. The Workspace servers also refuse Claude's requests unless the client has **Use this client for an AI-powered agent** selected under **Google Auth Platform > Clients**.